**With Shop by Razorpay, the checkout itself goes through Razorpay's own pages, correct?**

Yes. Shop by Razorpay, listed on the Claude marketplace, lets a user browse products, compare them, add them to a cart and check out, and the checkout step takes place via Razorpay's hosted checkout pages. "Hosted" means that Razorpay serves those pages. Razorpay's listing calls them secure, in the sentence "Browse, compare, add to cart, and check out via Razorpay's secure hosted checkout pages." That description of security is Razorpay's own. The four activities apply to shopping across Indian direct-to-consumer brands.